**Decision guide: choosing a Cowork finance plugin for deal work**

Several plugins from Anthropic's "Cowork and plugins for finance" announcement bear on deal work in Claude. A plugin brings Claude the domain expertise and workflow patterns of a particular function, and the tasks at hand indicate which one fits.

*The work is reviewing transaction documents, building comparable company analyses or preparing pitch materials.* Those are the deal workflows of Anthropic's investment banking plugin, which is aimed at bankers.

*The work is sourcing deals or running diligence.* Anthropic built its private equity plugin for these stages. With it Claude can go through large document sets, pull out standardized financial data, model scenarios and score opportunities against investment criteria.

*The work is general analyst work that is not tied to one function.* Anthropic's financial analysis plugin supports the baseline workflows all finance analysts need: market and competitive research, financial modeling, and PowerPoint template creation and quality checking. Anthropic's other four finance plugins, investment banking and private equity among them, target workflows specific to key finance functions.

*The work depends on Capital IQ Pro.* The S&P Global plugin, built by S&P Global as a partner, brings Capital IQ Pro into Claude's context. Company tear sheets, industry transaction summaries and earnings call previews are among its skills. Anthropic's stated reason for partner-built options is that finance professionals also rely on proprietary data and specialized platforms that no general-purpose plugin can replicate.